# Code review: a session request for Claude Managed Agents on Amazon Bedrock

The submitted body for the beta `POST /anthropic/v1/sessions` call was meant to keep the agent's tools and attach some notes:

```json
{
  "agent": {"type": "agent_with_overrides", "id": "<agent-id>", "tools": null},
  "environment_id": "my sandbox #2",
  "initial_events": [{
    "type": "user.message",
    "content": [{
      "type": "document",
      "source": {"type": "base64", "media_type": "text/plain", "data": "<base64-data>"}
    }]
  }]
}
```

**`"tools": null` removes the tools.** In an `agent_with_overrides` object, `tools`, `skills` and `mcp_servers` are full replacements. Null or an empty array clears the list, and only omission preserves what the agent has. Delete the key. If you later supply arrays, the limits are 256 tools, 20 skills folders and 20 MCP servers. `system` behaves similarly: null wipes the prompt, omission keeps it, and a replacement may reach 100,000 characters.

**`environment_id` is not a label.** It must be the ARN of the sandbox in which built-in tools run. It has to start with `arn:`, use printable ASCII within 2048 characters, and contain no space and no `#`. The submitted value has no `arn:` prefix and includes both forbidden characters.

**The base64 document is not a PDF.** Base64 documents must be PDFs with `media_type` set to `application/pdf`. Plain notes should go in as text:

```json
{"type": "document",
 "source": {"type": "text", "media_type": "text/plain", "data": "Release notes for the team."}}
```

Linking to the file is no alternative. Amazon Bedrock takes neither documents nor images by URL or by file ID, and images must be inline base64 data.